At six in the morning, the on-call engineer for a farm irrigation advisor is paged about a 400 `invalid_request_error` from the Claude API. She needs to know which failure it is before touching anything.

The wording tells her. The message begins with the position of the offending block, for example `messages.1.content.0`, and contains:

```text
`thinking` or `redacted_thinking` blocks in the latest assistant message cannot be modified. These blocks must remain as they were in the original response.
```

This is the modified-thinking error: thinking blocks in the request differ from what the API returned. It is separate from the prefix check failure, whose message says that a block is bound to a different conversation. Because the two differ, setting `prefix_mismatch_behavior` might not clear this one. She follows the position to the altered block and makes the app resend thinking blocks exactly as received.